An IT helpdesk agent swaps its instructions mid-conversation and gets its tools from an MCP server whose tool list sometimes changes. The team plans a move to Claude Sonnet 5.6 and wants a preparation list.

The goal is append-only conversations. When a `thinking` block goes back to Claude Sonnet 5.6, the Messages API checks that the system prompt, tools and earlier messages are unchanged, and by default returns a 400 error if they aren't. Before switching:

1. Search the code for anything that edits earlier content.
2. Replace each edit. Instructions or tools can be changed without an edit.
3. Pin the MCP server's tool list, since it can change.
4. Test on Claude Sonnet 5.6 outside a batch.

Teams whose history is managed by a product such as the Claude Agent SDK might have nothing to change.